A platform engineer named Olu is writing one small client to pull Claude spend for three business units. One uses Anthropic's API directly, one goes through AWS and one through Google Cloud. He wants to know which request settings can live in shared code.

All three can be queried with the beta Get Cost By Dimension endpoint (`GET /v1/organizations/analytics/cost`). The example requests for the Claude API, Claude Platform on AWS and Google Cloud (Anthropic managed) all send the same two headers:

```
anthropic-version: 2026-10-21
anthropic-beta: analytics-usage-cost-2026-08-24
```

Olu defines those as shared constants. The host and authentication differ per platform: the Claude API example uses a bearer API key at `api.anthropic.com`, the AWS example signs with SigV4, and the Google Cloud example uses a gcloud access token. The endpoint is not available to organizations with HIPAA readiness enabled.